OpenSEO is a plugin listed in the Claude marketplace on claude.com, and its subject is search engine optimization (SEO). The listing carries the tagline "SEO made simple." It also shows an "Add to Claude" link, which opens in a new tab and is how a user adds OpenSEO to Claude from the listing page. The address of the listing is https://claude.com/marketplace/plugins/openseo.